**Finding a custom tool's input parameters in the Anthropic Terraform provider**

The input parameters of a custom tool on a Claude Managed Agents agent are described by a JSON Schema. When the Anthropic Terraform provider (public beta) reads the agent, it returns that schema as one String value rather than as nested Terraform attributes. The value sits in `input_schema`, under the custom tool's entry in the `tools` list of the `anthropic_beta_agent` data source, and it can only be read. The full path and type are:

```
tools.custom.input_schema   (String, read-only)
```